The Google managed version of Claude Models on Google Cloud limits Enterprise Frontier Safeguards (EFS) for customer traffic to Claude Fable 5.2, Claude Fable 5.1 and Claude Fable 5. The support is in beta, on the Messages API. Under EFS, the company serving Claude or its customer holds the bucket containing safety data. A company starts by following this platform's own Google Cloud setup steps, which replace the setup steps used elsewhere.